A cookbook publisher's editing assistant runs out of room in the middle of a long reply. The response ends with `stop_reason` equal to `max_tokens`, and it includes an `mcp_tool_use` block that nothing later in the response answers. Meanwhile `typeset_chapter`, an async tool call already answered with `status: "running"`, is still working. The developer has to decide whether the cut-off response joins the history.

On the Claude Messages API it's left out of `messages`. When a `server_tool_use` or `mcp_tool_use` block has no result, the rule depends on `stop_reason`. A `pause_turn` response is sent back with no `user` message after it. A `tool_use` response has its `tool_use` blocks answered in one `user` message. With any other value, `max_tokens` included, the application omits the response.

There's a prompt caching effect to expect: after an omitted response, a late result can invalidate the cache from the previous result on.